A travel app fills in an itinerary card on screen as Claude generates it. The developer tuned the display code against a model later than Claude 5.5, then pointed a second deployment at Claude Opus 5. Now the card updates in finer steps, and his logs show the JSON arriving in shorter fragments.

This is expected behavior. The app streams structured outputs, the Claude Platform feature that constrains Claude's output to a JSON schema. On Claude Mythos Preview and on models with a version number of 5.5 or lower, Claude Opus 5 among them, structured outputs stream in smaller pieces than they do on later models.

The fix belongs in his display code. Any assumption about fragment size that he picked up from the later model doesn't carry over to Claude Opus 5, so the code that assembles the itinerary should cope with smaller pieces.